**Q: Does the Zoom Video SDK for Windows tell my app anything when a canvas snapshot works, or when it can't be taken?**

Yes, `IZoomVideoSDKDelegate` has one canvas snapshot callback for each case. `onCanvasSnapshotTaken` is called when a canvas snapshot is taken successfully; it receives the user as an `IZoomVideoSDKUser*` and a `bool` named `isShare`. When a snapshot cannot be taken due to compatibility, the SDK calls `onCanvasSnapshotIncompatible`, whose only parameter is the user. Override both in your delegate class, since every delegate method must be implemented, even if empty.

```cpp
void onCanvasSnapshotTaken(IZoomVideoSDKUser* pUser, bool isShare) override {
    // snapshot taken successfully
}

void onCanvasSnapshotIncompatible(IZoomVideoSDKUser* pUser) override {
    // snapshot not possible due to compatibility
}
```